The search came back clean, and yet two keys are still sitting in the repository. A developer at an insurance-quoting startup has worked through all six steps for moving Claude API calls out of a `limited` cloud sandbox in Claude Managed Agents (beta, header `managed-agents-2026-04-01`), and wonders whether something was skipped.

Nothing was. The six steps end by removing API keys that another organization owns and confirming that none remain. Keys from the session's organization, meaning the organization that runs the session, stay where they are, and so do keys from organizations on its trusted list. One exception applies: a Claude Code routine token from a trusted organization still counts as another organization's key.

The two leftover keys belong to a second job: move their remaining calls out of the sandbox and delete the keys, including any copies held in a vault.